**Q: I assumed our Claude Code gateway always moves to the next upstream on a 429. One developer got the 429 directly. Is failover broken?**

Check whether that upstream uses `forward_user_identity`. If it does, and the developer's email was forwarded to it, you saw intended behavior. Claude Code 2.1.267 (September 9, 2026) changed the gateway so that `forward_user_identity` upstreams return a 429 as-is to a developer whose email was forwarded. Before that release, the gateway failed over to the next upstream in this situation.

The stated reason was to make the proxy's per-user limits hold. The change was described only for `forward_user_identity` upstreams and only for developers whose email was actually forwarded, so look at both conditions when you diagnose the response.